**What does limited networking actually buy me?**

*Allowlisting hosts is extra upkeep. Which concrete threats does it address in Claude Managed Agents?*

Two, and in each case it works alongside other controls.

The first is sandbox code misusing a credential, for instance a script that sends the agent's key to an outside host. Limited networking is paired here with credentials stored in vaults and approvals for risky actions.

The second is data escaping over an open network, as when a `bash` command posts a file to an outside host. Its partner for this risk is the `web_fetch` domain list.

Claude Managed Agents is in beta, and these settings reduce risk without eliminating it. Limited networking also does not stop the agent from using a credential on a host you allowed.